**Q: Won't my executor mistake a half-finished advisor plan for a complete one?**

It gets told that the plan is incomplete. When the advisor tool (beta on the Messages API, type `advisor_20260301`) hits its cap, the API appends a notice to the advice text, and the executor, the model carrying out your task, receives it in its own context:

```text
[Advisor output truncated at max_tokens=2048.]
```

The number in the notice is whatever cap you chose. If your advisor returns plaintext `advisor_result` blocks, your client can see the marker too. The notice is added only when the advisor tool definition sets `max_tokens`, and the same condition governs the `stop_reason: "max_tokens"` field on the result block, which your code can check on both result variants.